The `match` block of an Anthropic federation rule sets the conditions a Google identity token must meet to be exchanged for Claude API access through Workload Identity Federation. For Google Cloud workloads, lock it to the narrowest scope that fits the use case: an exact `claims.sub`, a pinned `claims.email` and a pinned `audience`. On Google Kubernetes Engine, with `format=full` tokens, add a project `condition` as well. This fragment shows the first three:

```json
{
  "match": {
    "audience": "https://api.anthropic.com",
    "claims": {
      "sub": "104892101234567890123",
      "email": "inference-worker@my-project.iam.gserviceaccount.com"
    }
  }
}
```